Access Transparency events reach the Compliance API Activity Feed within 2 business days of the access. The transparency log (beta), the append-only signed record of these events, accepts an event only after it becomes eligible to be served, so the log never exposes one early. The write to the log happens first and the feed serves the event afterward. For a brief time an entry can therefore exist in the log while its event is absent from the feed, and this is not a discrepancy.